**Q: Quick check: if I share a Claude Doc by link, can whoever opens it also edit the text?**

They can't. People who open a Claude Doc from an "Anyone with the link" link can only view it. Setting up that kind of sharing takes three steps:

1. Open the doc.
2. Click Share.
3. Choose Anyone with the link.

According to Anthropic's Claude changelog entry of Dec 14, 2026, most new Claude Docs shared this way also open for people without a Claude account, and the same view-only limit applies to anyone arriving through the link.